A developer at a small tutoring company is starting a Windows desktop app with built-in video lessons. She wants a ready skeleton for the class that receives events from the video library, so she does not have to type every signature by hand.

The Zoom plugin for Claude, kept at `partner-built/zoom-plugin` in the GitHub repository anthropics/knowledge-work-plugins, has such a skeleton. Its Windows Video SDK reference file, `skills/video-sdk/windows/references/delegate-methods.md`, lists the callback methods of `IZoomVideoSDKDelegate`, the interface through which the Zoom Video SDK reports events. The file gives a C++ template to copy and fill in, with every callback declared with `override`:

```cpp
class MyDelegate : public IZoomVideoSDKDelegate {
public:
    void onSessionJoin() override {
        // Called when successfully joined session
    }
    // ...remaining callbacks follow in the template
};
```

She copies the whole template and adds her own code inside the callbacks that her lessons need.